Two kinds of workload each got a new Claude model in the autumn of 2025. For coding and complex agents, the model that Anthropic named its best at the time was released on September 29, 2025: Claude Sonnet 4.5. For real-time applications, high-volume processing, and cost-sensitive deployments that needed strong reasoning, Anthropic launched its then-fastest and most intelligent Haiku model on October 15, 2025: Claude Haiku 4.5.